Letting a language model such as Claude do its own lookups in a knowledge base takes two things: tool use and a retrieval function. With them, the model can retrieve the data it will draw on. This arrangement is optional, since the data may be retrieved by something other than the model and passed in with the query. Either way, the technique of combining retrieval with generation is retrieval augmented generation (RAG).